To avoid keeping a machine polling all night, a photo-printing shop starts its agent worker only when Anthropic calls a public URL. The developer wonders how to tell a real call from a forged one, and whether the checking key has to be threaded through the handler code.

This is webhook-driven wake for a Claude Managed Agents self-hosted sandbox. The credential for it is `ANTHROPIC_WEBHOOK_SIGNING_KEY`, whose value has the form `whsec_...`, and its job is webhook signature verification.

No threading is needed. Set the environment variable in the process that receives the webhooks, and the SDK reads it automatically for `client.beta.webhooks.unwrap()`.

The signing key is separate from `ANTHROPIC_ENVIRONMENT_KEY` (`sk-ant-oat01-...`), which gives access to the environment's work queue. A setup without webhook-driven wake, such as an always-on `EnvironmentWorker.run()` loop, doesn't need the signing key.